**Does the message text need `anthropic.String`?**

*I wrapped `System` in `anthropic.String` when creating my Claude Managed Agents agent in Go, so I set `Content: anthropic.String("hi")` on the user message too. The compiler refuses. What type does it want?*

`Content` on `anthropic.BetaManagedAgentsUserMessageEventParams` is a slice, and its elements are `anthropic.BetaManagedAgentsUserMessageEventParamsContentUnion` values. For text, fill the `OfText` variant with a pointer to `anthropic.BetaManagedAgentsTextBlockParam`. The `Text` field inside that block takes an ordinary Go string, so no wrapper is involved:

```go
msg := &anthropic.BetaManagedAgentsUserMessageEventParams{
    Content: []anthropic.BetaManagedAgentsUserMessageEventParamsContentUnion{{
        OfText: &anthropic.BetaManagedAgentsTextBlockParam{
            Text: "hi",
        },
    }},
}
```

Note the `&` in front of the text block, since `OfText` holds a pointer. With the Anthropic Go SDK, `msg` then goes into the `OfUserMessage` field of an event passed to `client.Beta.Sessions.Events.Send`.